# Design note: when Claude Code registers its URL handler and how to stop it

Deep links are `claude-cli://` URLs that open Claude Code in a terminal. They work only after Claude Code has told the operating system that it handles that scheme.

**Triggers.** On macOS, Linux and Windows, two actions cause registration. One is sending anything to an interactive `claude` session, whether a message or a command such as `/help`. The other is starting Claude Code in agent view, as `claude agents` does, inside a folder you have trusted. An interactive session that is started and never sent anything registers nothing.

**Footprint.** Registration touches user-level locations and no others:

| Platform | Handler location |
| - | - |
| macOS | `~/Applications/Claude Code URL Handler.app` |
| Linux | `claude-code-url-handler.desktop` under `$XDG_DATA_HOME/applications`, defaulting to `~/.local/share/applications` |
| Windows | `HKEY_CURRENT_USER\Software\Classes\claude-cli` |

**Opting out.** To prevent registration entirely, give `disableDeepLinkRegistration` the string value `"disable"` in `settings.json`:

```json
{
  "disableDeepLinkRegistration": "disable"
}
```

An administrator who wants the rule applied across an organization puts the setting in managed settings instead, which keeps users from re-enabling registration.

**Scope.** The setting governs `claude-cli://` links only, and other schemes fall outside it. The Claude Code VS Code extension, for instance, registers a separate handler at `vscode://anthropic.claude-code/open`. A link to that address opens a Claude Code tab in the editor, where a `claude-cli://` link would open a terminal window.